An IT lead at a logistics company on Claude's Enterprise plan gets a puzzled ticket. An employee says the Claude panel in his work browser behaves differently from the one on his personal Max account: in manual approval mode at work it proposes a plan first, and at home it doesn't.

The difference comes from how the Claude in Chrome side panel runs. It normally runs as a Claude Cowork session. On Enterprise plans, that requires an owner to enable two things: Claude in Chrome and Cowork in the cloud. Until then, the side panel uses the classic experience, where "Manually approve" mode starts with a plan for the user to approve. To give staff the Cowork side panel, the IT lead asks an owner of the Enterprise organization to enable both.